Redemption of fallback credit on Claude Platform is described separately for each mode and each platform. Fallback credit depends on a credit token that some refused Claude API requests have, and it is redeemed by a retry that matches certain conditions. The Fallback credit redemption reference states how each mode handles this and how each platform handles it, so the entry to read is the one for the mode and platform that an application actually uses.